Measuring impact when conversations are erased after seven days required creativity at the National Domestic Workers Alliance. The nonprofit anonymizes and aggregates conversations, and it does weekly monitoring to extract themes and key impact indicators. Senior director of product Laura Liibbe said the loss of data can be significant for impact analysis but judged the tradeoff worthwhile because it protects workers' data. The deletion rule applies to user conversations with Ask Aya.